For a request to move along a chain of hooks in the Anthropic SDK, each hook needs the request itself and something to hand it to. That second item leads to another hook when one follows, and at the end of the chain it sends the request using the HTTP client. The SDK calls it the next handler. A function whose parameters include the outgoing request and this next handler can serve as a middleware.